**`thread_not_found` triggered by message content**

`thread_not_found` (HTTP 404) can result from content alone on a message thread, the beta that lets the Claude API keep a conversation between requests. A continue request can get it when its new messages add something the stored conversation can't take. One example is the first image in a conversation that had none. With async tools, a `tool_result` block with `status: "running"` can do it, and so can a later `tool_result` block for such a call. Compaction is a further cause: a `compaction` block in the previous response, or one that has a summary in the new messages.